**Our security team wants every permission to live in AWS policies. Can calls to Claude Platform on AWS be governed that way, and what prefix do the actions use?**

Yes. Claude Platform on AWS relies on AWS Identity and Access Management (IAM) for access control, so the permissions go in AWS policies. Each API route corresponds to an IAM action, and all of those actions sit under the service prefix `aws-external-anthropic`. To let a principal call `POST /v1/messages`, for example, you would allow this action:

```text
aws-external-anthropic:CreateInference
```

Writing each policy action by action isn't always necessary. Managed policies exist for common access patterns, among them `AnthropicReadOnlyAccess` and `AnthropicInferenceAccess`.